**Troubleshooting: "The firm selling Anthropic shares isn't on Anthropic's unauthorized list"**

*Situation.* An investor is offered an interest in Anthropic stock through a special purpose vehicle (SPV). They look at Anthropic's published list of firms not authorized to buy or sell its shares. The firm is absent, or it was once listed and has since been removed, and the investor concludes the deal is approved.

*Why that conclusion is wrong.* Anthropic's Help Center article on unauthorized stock sales, originally published February 11, 2026, named Unicorns Exchange as a firm not authorized to buy or sell Anthropic shares. Any sale or transfer of Anthropic stock, or of an interest in it, offered by a listed firm is void and will not appear as recognized on Anthropic's books and records. The list is updated periodically based on current information. Taking a firm off it does not mean Anthropic recognizes or approves any related investment vehicle.

*The rule that actually decides the matter.* Anthropic's bylaws restrict transfers of both its common stock and its preferred stock. Without approval from the Board of Directors, a sale or transfer of the stock or of any interest in it is void, whichever firm offers it.

*The SPV makes it worse.* Anthropic does not allow SPVs to acquire its stock, and a transfer of shares to one is void. Offers to join Anthropic's past or future financing rounds through an SPV are prohibited.

*What to do.* Validate any purported Anthropic investment independently instead of relying on a firm's absence from the list. Anthropic does not recognize unapproved transfers or SPV-based interests.